# How to set up a Slack channel for Claude Tag through the API

These steps use the Claude API's beta Slack Channels endpoints for Claude Tag.

**1. Check whether the channel is already set up (optional).** The List request for a workspace becomes a single-channel lookup by Slack identifiers when it also passes `slack_channel_id`:

```
GET /v1/organizations/claude_tag/slack_channels
```

The response's `data` holds the channel if it is set up and is empty otherwise. `limit` and `page` have no effect on such a lookup.

**2. Send the Set Up request.**

```
POST /v1/organizations/claude_tag/slack_channels
```

The channel comes back with its identifier. Repeating the request is safe, because a channel that was already set up in claude.ai, by Claude's first use in it or by an earlier request is returned as the existing channel.

**3. Expect a check with Slack.** Before setup, Claude's Slack app confirms three things with Slack: the channel is in the workspace, it is not archived, and the app can see it. A failed confirmation produces a 404.

**4. Include `settings` if the channel needs its own values.** They are applied the way the Update endpoint (POST `/v1/organizations/claude_tag/slack_channels/{id}`) applies them. Under those rules an omitted setting is unchanged, a null one is cleared and inherited, a single refused value blocks every setting in the request, and a group direct message takes no settings (Update returns 400 for it).

**5. Handle a refusal of the settings.** Setup and applying `settings` are separate steps. If the second step is refused, the response is that refusal, yet the channel remains set up with every setting unset. Its identifier is in the error's `details.slack_channel_id`.